# Questions and Answers About PayPal and Claude

**How many PayPal employees use Claude?**
The PayPal customer case study on claude.com put the number at more than 12,000, measured as Claude Enterprise monthly active users. Those employees were spread across product, technology, and sales.

**How did PayPal describe its approach to introducing AI tools?**
A quotation from PayPal in the case study said that in 2025 the company gave employees access to the leading AI tools and "let the results speak for themselves." It added that Claude had become a trusted collaborator, pointing to the fact that PayPal's people turned to it as "an everyday thought and execution partner."

**What is AMOS?**
AMOS stands for Account Management Operating System. It is an AI-powered analytics platform built on Claude and used by PayPal's account management teams.

**What do account managers get from AMOS?**
They get three kinds of output: portfolio insights, merchant health diagnostics, and pipeline intelligence. These arrive in minutes where they once took days. Manual dashboarding is replaced by conversational access to live data.

**Does PayPal work with Anthropic on anything for people outside PayPal?**
Yes. Anthropic offers a course named AI Fluency for Small Business, and PayPal is a partner on it.

**Who is the AI Fluency for Small Business course for?**
It is meant for small business staff in a range of roles, including leadership, supply chain operations, back-office management, and customer interactions. Its aim is to help them build practical collaboration skills.